**Comparison: Google Cloud's Native Cost Tools and the Claude Apps Gateway**

Organizations that run Claude Code on Google Cloud can draw on two sets of cost tools. One set is native to Google Cloud. The other comes from the Claude apps gateway, a self-hosted service that runs in the organization's Google Cloud project between Claude Code and Claude on Google Cloud. The gateway ships in the same `claude` binary that developers already use.

**Native to Google Cloud**

| Capability | What it does |
|---|---|
| Per-project billing | Hosts a dedicated project for Claude Code as a clean way to track costs |
| Billing budgets and alerts | Sends notifications as actual spend crosses thresholds the organization defines |
| Spend caps (Preview) | Enforces a service-level budget that can be lifted manually |
| BigQuery exports | Allows Claude spend to be analyzed alongside other cloud costs |
| Quotas | Limit requests, input tokens and output tokens per minute, for each model family and endpoint location |
| Provisioned throughput | Reserves capacity for a fixed fee instead of pay-as-you-go |

**Added by the gateway**

The gateway's contribution starts with identity. Developers sign in through the organization's identity provider (IdP), such as Google Workspace, so each request carries a verified identity. That identity lets administrators set spend caps per user, per IdP group or for the whole organization, over a day, a week or a month.

The two kinds of cap differ in scope. Google Cloud's spend cap, which is in Preview, applies at the level of a service. A gateway cap applies to a developer. Even when it is set on a group or on the organization, it acts as a default that each member inherits individually, and it is not a shared pool.